# How to add a service account to a workspace with the Claude API

The Claude API has an organization endpoint called Create Service Account Workspace Member. It places a service account in a workspace and gives it a role there.

**1. Get the right credential.** The call requires an OAuth access token that carries the `org:admin` scope. There are two ways to obtain one: run `ant auth login --scope org:admin`, or use a workload identity federation rule. An Admin API key is not accepted by this endpoint.

**2. Build the URL.** Send a `POST` to `/v1/organizations/workspaces/{workspace_id}/service_accounts`, and put the ID of the target workspace in the `workspace_id` path parameter.

**3. Write the body.** It has two parameters. `service_account_id` is the tagged ID of the service account to add, such as `svac_01SDCCSbTxrXDpWc1phhtcfK`. `workspace_role` is the role that the service account should have in this workspace.

**4. Send the request.** This call adds the service account as a workspace admin:

```bash
curl https://api.anthropic.com/v1/organizations/workspaces/$WORKSPACE_ID/service_accounts \
    -H 'Content-Type: application/json' \
    -H 'anthropic-version: 2026-10-21' \
    -H "Authorization: Bearer $ANTHROPIC_API_KEY" \
    -d '{
          "service_account_id": "svac_01SDCCSbTxrXDpWc1phhtcfK",
          "workspace_role": "workspace_admin"
        }'
```

The shell variable here is named `ANTHROPIC_API_KEY`, but the value sent after `Bearer` has to be the OAuth access token from step 1. The `anthropic-version` header is optional for this endpoint; the example sets it to `2026-10-21`.